# Design note: gateways in front of the Claude API on version 2026-10-21

## Background

A common layout puts a gateway between an application and the Claude API. The gateway checks a token, and the API behind it checks an API key. Python SDK v1, TypeScript SDK v0 and C# SDK v12 supported this by sending a key and a token in separate headers. The SDK releases for `2026-10-21` put either kind in `Authorization`, so a client has room for only one credential. In C# SDK v13, for instance, it is `ApiKey`, `AuthToken` or `ClientOptions.Credentials`.

## Case 1: a token for the gateway and a key for the API

Make the token the client's credential and add the key as a default header.

```python
# Python SDK v2
client = Anthropic(auth_token=token, default_headers={"X-Api-Key": key})
```

```typescript
// TypeScript SDK v1
const client = new Anthropic({ authToken, defaultHeaders: { "X-Api-Key": apiKey } });
```

The gateway reads the token and removes `Authorization` before it forwards the request. That step matters because the Claude API expects a single credential per request. The API accepts a key in either header, so `X-Api-Key` works on the forwarded request.

## Case 2: a proxy that reads only `X-Api-Key`

Either change the proxy to read `Authorization` or move the key back in the client. The Ruby SDK does the latter with a middleware lambda:

```ruby
send_x_api_key = lambda do |req, nxt|
  next nxt.call(req) unless req.headers["authorization"] == "Bearer #{api_key}"
  nxt.call(req.with(headers: {**req.headers.except("authorization"), "x-api-key" => api_key}))
end
```

`Anthropic::Client.new` takes it as `middleware:`. `Anthropic::AWSClient` lacks that argument, so each of its requests must carry `request_options: {middleware: send_x_api_key}`.